Anyone can install an iOS or macOS app, so special access that an organization holds through the Cyber Verification Program or a comparable program doesn't carry over to the app's attested Claude API calls. Claude Mythos models, other special-access models and relaxed safeguards remain off limits. Every Claude model offered to all customers is still callable. These are the model limits for apps that authenticate with App Attest.